**Collect the results, then reply once**

After running a turn's worth of browser calls, an application gathers its answers and sends them together in a single `user` message, not one message per action. Each `tool_use` gets exactly one `tool_result` that echoes `toolset_name`, and a successful click needs only a short line like `Clicked element ref_3.` The Claude API's browser use tool (`browser_toolset_20260801`) inherits this arrangement from the batch contract of the computer use tool. It departs from that contract in its halt text, which answers calls skipped after a failure, and in the content of successful results.